**Q: Doesn't the cluster health skill in the Elastic plugin for Claude just list everything that could be wrong and leave the fix to me?**

No. The `elasticsearch-cluster-health` skill in the Elastic plugin for Claude diagnoses a non-green Elasticsearch cluster and surfaces the single most likely cause, together with remediation. The output is one leading explanation plus a way to address it. "Non-green" here means a cluster whose status is yellow or red. The skill is meant for cases where an operator reports either of those statuses, unassigned shards or allocation failures. An operator who tells Claude that a cluster has turned yellow with unassigned shards is describing a case that this skill targets.